# Self-check: true or false about Claude Sonnet 5.6?

Decide on each statement about the Messages API before reading the answer.

**1. "A desktop agent on Amazon Bedrock that uses `computer_20251124` with Claude Haiku 5.5 keeps working after the model changes to Claude Sonnet 5.6."**
False. Claude Haiku 5.5 and Claude Sonnet 5.5 accept that version on Amazon Bedrock, but Claude Sonnet 5.6 offers computer use through `computer_toolset_20260801` and gives a 400 error for all earlier versions.

**2. "A request with 100 strict tools is within the limit."**
True. Strict tools are those marked `strict: true`, and Claude Sonnet 5.6 permits 256 per request. On Claude 5.5 and earlier models the ceiling is 20.

**3. "Claude Sonnet 5.6 lifts every JSON Schema limitation."**
False. The complexity limits are higher, and the limits on optional and union-type parameters don't apply. The remaining JSON Schema limitations are still in force.

**4. "A Claude Sonnet 4 editor integration should keep its `undo_edit` code."**
False. That code is removed. Claude Sonnet 5.6 works only with `text_editor_20250728`, and the tool is named `str_replace_based_edit_tool`. If the same integration uses code execution, it upgrades to `code_execution_20260521`.

**5. "A stop-reason handler written for Claude Sonnet 4 needs a new value for responses that run out of context."**
True. A stop reason tells your code why a response ended. Claude Sonnet 5.6 reports `model_context_window_exceeded` when the response has filled the context window, so that value must be added to the handler.